**Strict template (Template Pattern)**

The strict template is the form of the Template Pattern (putting an output-format template in a skill) that the skill-creator skill's `output-patterns.md` reference, in Anthropic's anthropics/financial-services repository, recommends for strict requirements like API responses or data formats. Its sample demands the exact structure and spells out what goes under each heading:

```markdown
## Report structure

ALWAYS use this exact template structure:

# [Analysis Title]

## Executive summary
[One-paragraph overview of key findings]

## Key findings
- Finding 1 with supporting data
- Finding 2 with supporting data
- Finding 3 with supporting data

## Recommendations
1. Specific actionable recommendation
2. Specific actionable recommendation
```